**Why a gateway setup may still ask for a GCP project and region**

The Claude Office add-in builds the request URL itself when a gateway passes traffic through in Vertex's wire format, and the Google Cloud project and region form parts of that URL's path. For that reason an admin on the gateway path can be asked for `gcp_project_id` and for `gcp_region`, whose typical value is `us-east5`. The two keys are required when the gateway is configured with `vertex` as its `gateway_api_format`.